Enterprise managed settings gained support in Claude Code 2.0.68, released December 12, 2025. The release note directed organizations to contact their Anthropic account team to enable the feature. Version 2.0.68 also improved leaving plan mode, showing a simplified yes/no dialog instead of throwing an error when the plan was empty or missing.